The Prefect plugin for Claude supports several kinds of work once Prefect Cloud is connected. It can be used to diagnose runs that have failed, are late, or are stuck. It can also review the health of a workspace and its workers, and search current Prefect documentation and release notes. The hosted tools behind all of these tasks are read-only.